The `anthropic-sdk-rust` repository's `CLAUDE.md`, Anthropic's guide for contributors, requires actionable error text. A message names three things: the option, where its value came from, and the fix. Every failed check has a message of its own, and that message includes the actual value unless the value is a secret. The guide also forbids telling failures apart by matching an error's text, on the grounds that the text "changes without notice."